**Worked example: reading three replies on Google Cloud (Anthropic managed)**

An administrator whose organization runs on Google Cloud (Anthropic managed) checks an external key with the Claude API's Validate External Key endpoint, which belongs to the beta organization API. Authentication comes from gcloud application-default credentials rather than an Anthropic API key:

```bash
curl https://claude.googleapis.com/v1/projects/$ANTHROPIC_GOOGLE_CLOUD_PROJECT/locations/global/claudeOrganization/invoke/v1/organizations/external_keys/$EXTERNAL_KEY_ID/validate \
    -X POST \
    -H 'Content-Length: 0' \
    -H 'anthropic-version: 2026-10-21' \
    -H "Authorization: Bearer $(gcloud auth application-default print-access-token)"
```

A validation result is an object of three fields: `type`, `status` and `error`. The `type` value is fixed at `"external_key_validation"`, its default.

First case, the KMS key works:

```json
{
  "error": null,
  "status": "success",
  "type": "external_key_validation"
}
```

Second case, the roundtrip against the key fails or times out. The HTTP status can still be 200:

```json
{
  "error": "error",
  "status": "failure",
  "type": "external_key_validation"
}
```

The administrator treats this as a failed check because `status` says so, whatever the HTTP code reads.

Third case, the request is rejected with HTTP 403. Here the administrator looks in the body at `error.details.error_code`, where this endpoint can report `sandbox_egress_restricted`. The general HTTP errors that apply to every Claude API method are also possible, so a script around this call needs a branch for each of these outcomes.